**Cleaning up after a Managed Agents experiment**

A finished Managed Agents experiment, such as a prompt evaluation, leaves behind an agent and the environment (its container template) that were created for it. Cleanup is done by archiving each one using the ID returned at creation. In the Anthropic Python SDK, the agent is handled by `client.beta.agents.archive(AGENT_ID)` and the environment by `client.beta.environments.archive(ENV_ID)`.

```python
# AGENT_ID = agent.id and ENV_ID = env.id, saved at creation
client.beta.agents.archive(AGENT_ID)
client.beta.environments.archive(ENV_ID)
print("archived")
```